The story-brand skill in the Zebra BI plugin for Claude sets the brand that data stories are dressed in. That brand applies to the PDF, the PowerPoint deck and the Excel workbook around the Zebra BI charts. The skill also sets the voice in which a data story's narrative is written.